When a mod in Claude Code checks a tool call, it may want to treat read-only calls differently from the rest. Version 2.1.304 (October 19, 2026) put that information on the event itself: the mod's `tool.check` event gained a property that is set for read-only tool calls. Inside the hook that handles the event, the property is `e.isReadOnly`.